**Design note: choosing `tool.check` over `tool.call` for a team guard in Claude Code**

Our Claude Code mod must be able to refuse tool calls while leaving the `PreToolUse` hooks in project settings in place. We compared two mod events.

**`tool.call`.** `PreToolUse` hooks from settings files other than managed settings, and from plugins' `hooks/hooks.json`, are part of Claude Code's own behavior. They run only after the last mod calls `next`, the function that passes the event on. If our hook answers the call without `next`, those hooks never run. If it calls `next`, it learns their decision from the result that comes back.

**`tool.check`.** This event fires once the `PreToolUse` hooks have run, so they have had their turn. Its `allow` has limits, because some permission rules and `PreToolUse` hook decisions can't be replaced by it. Our mod only refuses, so we chose this event.

**Failure handling.** At `tool.check` a refusal still holds after `next` resolved, so the `.catch` error handler skips the `next.called` test. In this JavaScript, `checker` is our hook function:

```javascript
on('tool.check', checker).catch(async ($, e, next) => {
  return { decision: 'deny', reason: 'The check failed: ' + next.error.kind }
})
```

`plugin.register` works the same way with `{ refuse: 'the reason' }`. If we add a guard there, a refusal on v2.1.326 or later leaves the other mod's entire plugin out.

**Ordering.** We install the mod ourselves, and among installed mods each one runs before those in its manifest's `dependencies`. Our guard therefore runs ahead of the helper mod it lists there. Within our module, hooks follow the order in which `register` calls `on`, so the logging hook is registered before `checker`.